**Q: What does the TypeScript look like for applying the `add-imap-uid.sql` migration from code in the claude-agent-sdk-demos email agent?**

The programmatic option in the email-agent demo (anthropics/claude-agent-sdk-demos) opens the SQLite database, reads the SQL file, and executes it:

```typescript
import { Database } from "bun:sqlite";
import { readFileSync } from "fs";

const db = new Database("database/emails.db");
const migration = readFileSync("database/migrations/add-imap-uid.sql", "utf-8");
db.exec(migration);
console.log("Migration complete!");
```

`Database` comes from Bun's `bun:sqlite` module, and `readFileSync` from `fs` loads the migration as a UTF-8 string. Passing that string to `db.exec` applies it to `database/emails.db`. Once it has run, the `emails` table has an `imap_uid` column, which is `NULL` for existing emails and populated for emails synced afterward.